Writing prompts, configuring agents, running agents on hosted environments, monitoring usage and costs, and managing access and security for each workspace are all tasks covered by tools in one Anthropic development environment. Google Cloud customers receive access to it when they use Claude Models on Google Cloud (Anthropic managed). That environment, built for observing and managing agents with Claude, is the Claude Console.